A ~59.2 MB MP4 completed on the backend in about 32-34s in a hosted sample of Zoom Scribe's synchronous fast mode, yet some browser requests timed out before that. A ~38.6 MB MP4 took about 26-37s and a ~17.2 MB MP4 about 26s. The Scribe troubleshooting guide in the partner-built Zoom plugin (anthropics/knowledge-work-plugins) reports these observations and notes that a healthy backend and valid request path do not prevent a public HTTPS timeout. Synchronous processing that outlasts the edge/proxy path is the guide's likely cause for `504 Gateway time-out`.